**Environment worker: what a queued session waits for**

The environment worker is the process you run on your own infrastructure to serve a `self_hosted` environment in Claude Managed Agents (beta). It claims sessions from that environment's queue. Until a worker makes the claim, a newly created session simply waits there. The absence of any connected worker does not cause the session to fail; it remains queued.